**No trash folder for Claude docs**

Someone who removes a document from Claude Docs and then looks for a trash to recover it from won't find one. Teammates and outside invitees who had access lose it too, since the doc stops being available to all the people it was shared with. An owner who may want the content later can click "Export" and save a copy beforehand, because deleting a doc in Claude Docs is permanent.